A developer at a small bakery chain wants the Ruby ordering app to draft product descriptions with Claude. Her first idea is to assemble HTTP calls by hand, and she wonders whether a ready-made library exists and whether her runtime is recent enough for it.

The Anthropic Ruby SDK is the library for this job. It gives convenient access to the Claude API from any application running Ruby 3.2.0 or higher, so the first check is that the ordering app is on at least Ruby 3.2.0. The gem is named `anthropic`, and Bundler adds it to the application's `Gemfile` with one command:

```bash
bundle add anthropic
```

With the gem installed, she creates a client with `Anthropic::Client.new` and calls `anthropic.messages.create` to send each product's details to Claude.